Enterprise Frontier Safeguards (EFS) customer-owned storage, a Claude Platform beta that keeps Sealed Safety Data in your own bucket, depends on you to spot a bucket failure. The sign to track is whether new objects keep appearing under `slab/`. Don't count on an email or the bucket's status for a warning. After you notice a problem, restore the bucket and tell your Anthropic account team as soon as you can, since delay can cost you data.